`Params` classes describe requests in the Anthropic C# SDK. Each instance is passed to its corresponding client method, and the Claude API's response is deserialized into an instance of a C# class. `MessageCreateParams`, for example, pairs with `client.Messages.Create`, whose return type is `Task<Message>`. These types are built around the documented API, yet the SDK also supports working with parts of the API that are undocumented or not yet supported.

```csharp
using Anthropic;
using Anthropic.Models.Messages;

AnthropicClient client = new();

MessageCreateParams parameters = new()
{
    MaxTokens = 1024,
    Messages = [new UserMessageParam { Content = "Suggest a book title" }],
    Model = Model.ClaudeOpus5_6,
};

var message = await client.Messages.Create(parameters);
```